Claude Opus 5.5 does not allow thinking to be turned off, since its adaptive thinking is always on. Anthropic's instruction to developers has two parts: omit the `thinking` field from the request, and set the depth of thinking with `effort`.

```text
thinking   omit this field
effort     sets thinking depth
```

A request to Opus 5.5 therefore controls how deeply the model thinks, not whether it thinks.